**Claude Managed Agents and identity lifecycle events**

Claude Managed Agents needs a follow-up whenever an identity changes on Claude Models on Google Cloud (Anthropic managed), the Anthropic-run Claude API reached through a Google Cloud project. Two events call for it: removing a user and rotating a service account. In both cases, go through every session and deployment that the identity created. The review matters because revoking Google Cloud access doesn't end that work. Running sessions stay active, and scheduled deployments continue their runs after the revocation.